**Drawing a heat map, sparkline, or game board in a Claude Code mod**

Heat maps, sparklines, and game boards can all be built from characters laid out in a grid, each with a color. A Claude Code mod gets that kind of picture from the `Raster` element, which arranges colored character cells in rows and columns. The terminal renders it, which sets it apart from the `Svg` element, whose documents draw in the Desktop app and the VS Code extension.